Claude Code's prompt cache is server-side: it lives in whichever infrastructure serves the model, which depends on how the user authenticates. With an API key, a Claude subscription or Claude Platform on AWS, it is in Anthropic's infrastructure, accessed through the Claude API. With Amazon Bedrock or Google Cloud's Agent Platform, it is in the cloud provider's serving infrastructure. Wherever it lives, entries expire after a period of inactivity.